**Q: Comments pile up on all our channels and I lose track of what we've answered. Does Windsor.ai for Local Business have a way to collect the ones we missed?**

Use the `/comment-inbox` command in the Windsor.ai for Local Business plugin for Claude. It gathers comments from Instagram, TikTok, YouTube, your Facebook Page and your LinkedIn Page, plus replies on Threads, picking out those that have no answer from your account. It then drafts replies. The posting or hiding happens after you approve. Google reviews are handled by a separate command, `/review-replies`, which finds Google Business Profile reviews without an owner reply.